**Q: I broke project usage out by RBAC group, summed the rows, and got more than our org total. Did I mess up?**

No, that can happen. On Get Project Usage (`GET /v1/organizations/analytics/projects`, Claude API beta, Claude Enterprise plan, `read:analytics` key), `group_by[]=rbac_group_id` attributes a user to every group they held at any point during each covered UTC day. The grouped rows aren't an exclusive partition, so they can sum above org-level totals.

The other supported dimension is `user_id`, which breaks projects out per member. `group_by[]` allows at most 100 entries, and an unsupported dimension returns 400. Grouped rows carry the requested dimension values as extra fields and paginate through `next_page` like ungrouped responses.

```bash
curl -G https://api.anthropic.com/v1/organizations/analytics/projects \
    -d 'group_by[]=user_id' \
    -H 'anthropic-version: 2026-10-21' \
    -H "Authorization: Bearer $ANTHROPIC_API_KEY"
```